**My TypeScript agent sometimes gets blocked from running a tool. Once the run is over, how can I see exactly what it tried to do?**

Look at the `permission_denials` array on the result message. In the TypeScript Agent SDK (`@anthropic-ai/claude-agent-sdk`), each entry is an `SDKPermissionDenial`, which describes one denied tool use:

```typescript
type SDKPermissionDenial = {
  tool_name: string;
  tool_use_id: string;
  tool_input: Record<string, unknown>;
  auto_mode_unchecked?: "no_check_in_session" | "no_verdict";
};
```

The first two fields are strings giving the tool's name and the ID of the tool use. `tool_input` is an object with string keys and values typed `unknown`, so narrow the values before using them. The fourth field is optional and needs Agent SDK v0.3.337 or later.